Obituary drafts at a small-town newspaper go through a Ruby script, and the editor wants Claude to tidy their grammar. The freelancer who maintains the script has typed several guesses at a library name built around the word "claude" and isn't sure which package to trust.

The Anthropic Ruby SDK is the library for calling the Claude API from Ruby, and it is named after the company. The gem is called `anthropic`, and it is installed from the shell:

```bash
gem install anthropic
```

The script loads it under the same name and then creates the client object, whose class is `Anthropic::Client`:

```ruby
require "anthropic"

client = Anthropic::Client.new
```

So there are three spellings to get right: `anthropic` after `gem install`, `"anthropic"` after `require`, and `Anthropic::Client` for the class that sends requests.